Four endpoints show a granular OAuth scope with no level suffix among Zoom Phone's directory, emergency address, emergency service location, external contact, fax and firmware update rule groups. Every other endpoint in those groups appears only with `:admin` and `:master` scopes. The `oauth` skill of the Zoom plugin for Claude (anthropics/knowledge-work-plugins) gives `phone:read:list_fax_log` to "Get extension's fax logs", `phone:read:fax_log` to "Download fax file", and `phone:write:send_fax` to both "Send fax" and "Upload fax file". All four belong to the Fax group.